A mobile studio's coding agent ports game screens to a new UI framework. It takes dozens of ordinary edit-and-test turns, then meets one structural choice that derails everything if it goes wrong. Paying frontier prices for every turn feels wasteful.

This shape matches the advisor strategy. A smaller model, called the executor, runs the loop and escalates on demand to a frontier model, which is consulted for plans and corrections. The strategy fits serial work that is hard only in spots. Spending on the frontier model scales with how often the executor gets stuck.

The studio enables it by adding the advisor tool, a beta feature, to its requests. An advisor can help only when the executor consults it, so the consult rate needs measuring. The pairing is worth keeping only if it beats a single model's whole curve of score against spend.